**When to ask for more reps after folding a subagent**

More repeated runs, or reps, are the recommended response to one specific eval pattern. The folded system loses just one rep, the loss falls on a task that the change ought not to affect, and reading the trace reveals no explanation. Guidance for the extra runs sits in `SKILL.md` under "When a result is unclear". Anthropic's single-agent-loop-kit calls this pattern "Unclear", one of the outcomes it lists for converting a subagent into a skill and tools of the main agent.